A concert ticketing company's release assistant started its test suite, and Claude then paused by calling the wait tool. When the tests finish, the developer has two things to tell Claude: the pause is over, and here is the outcome.

With async tools on the Claude API, one `user` message carries both. Here `toolu_02` is the wait call, and `toolu_01` is the test call, first answered with a running result and now receiving its late result:

```json
{
  "role": "user",
  "content": [
    { "type": "tool_result", "tool_use_id": "toolu_02", "content": "A result arrived." },
    { "type": "tool_result", "tool_use_id": "toolu_01", "content": "227 passed, 1 failed: test_login" }
  ]
}
```

The pattern extends beyond waits. Whenever Claude's last response contained tool calls, a late result travels in the message that answers them. One case has separate handling: a response with a server tool call or an MCP connector call that has no result yet.